Year-end 1099 prep drives the most action items, and for that reason it goes ahead of the quarterly tax estimate when a small business owner needs both. Some users reach this situation by asking for a "year-end summary." Claude is told to start with the 1099 work and leave the quarterly calculation for the end, an ordering set by the tax-season-organizer skill in Anthropic's Small Business plugin.